**Q: Our policy shop is tiny. Has any nonprofit with almost no policy staff reported doing large-scale legislative work with Claude?**

One nonprofit quoted on Anthropic's Claude for Nonprofits page has a one-person government affairs team. It said that with Claude's help, that team turned its analysis of more than 750 state anti-trafficking policies into recommendations that local advocates can take to their legislators. The purpose of the recommendations, it said, is to close gaps that leave people vulnerable. The organization described its view of the tool this way: "We think of Claude as a research fellow who never gets tired."